# Four skills that will not write for you: a comparison

Anthropic's claude-for-legal repository includes a Law Student Plugin in which several skills deal with a student's own written work. All four compared here leave the writing to the student, but they differ in what they supply and how firmly they hold the line.

| Skill | What it gives | What it withholds |
|---|---|---|
| `/law-student:legal-writing [path-or-paste]` | Structural feedback on any draft | Any rewrite |
| `/law-student:irac-practice` | A grade on structure, issues, rules and analysis | Any rewrite |
| `/law-student:outline-builder [subject]` | A topic tree, sub-topic slots and case placeholders | A populated outline from a syllabus alone |
| `/law-student:case-brief [case]` | A template in the student's preferred format, plus pushback | The brief itself |

The legal-writing skill is the strictest. It says what is weak in a draft, and it answers a rewrite request by politely declining and offering more specific structural feedback.

The irac-practice skill is narrower in scope. It grades essays written in IRAC form (issue, rule, application, conclusion), and it tracks patterns from one session to the next.

The plugin's README says outline-builder and case-brief apply the same rule "in a softer form." Outline-builder starts or extends an outline in the student's format and asks Socratic questions while the student enters rules taken from their own notes and casebook. Case-brief behaves identically under both learning styles, drill-me and explain-to-me: it challenges what the student wrote and does not brief the case. When a student pastes in the case text, the skill can pull the court's own language into the template slots, which the README treats as pointing at the source and not as writing for the student.